A genealogy app's users often pause to dig through family papers, and their next question then fails with `thread_not_found`. The app uses message threads (Messages API beta), which hold a conversation on the server only briefly, so it needs a restart routine.

First, strip `cache_control` breakpoints from earlier messages in the app's own copy. If the app places message breakpoints itself, it keeps one on the last block, which holds the request within the limit of 4. Next, send the full conversation in a new create request with `system` and any `tools`, omitting any response that stopped with `schema_enforcement_failed`. In Python, with `history` as the cleaned copy including the new question:

```python
client = anthropic.Anthropic()

replay = client.beta.messages.create(
    model="claude-opus-5-6",
    max_tokens=1024,
    system="You help users trace family history.",
    messages=history,
    thread={"type": "create"},
    betas=["message-threads-2026-08-12"],
)
```

Later turns continue with `"previous_message_id": replay.id`.